**We're moving off one identity provider. Must I fetch every Claude federation rule and filter client-side to see which ones depend on it?**

The API can filter for you. In the Anthropic Python SDK, `client.organization.federation.rules.list()` returns Workload Identity Federation (WIF) rules, and the optional `issuer_id` argument limits the result to a single issuer. To retire a rule, pass its `fdrl_...` ID to `archive`, which returns an object with `id` and `archived_at`:

```python
client = anthropic.Anthropic()

rules = client.organization.federation.rules.list(
    issuer_id="fdis_01ABCDEFabcdef0123456789XY"
)
for rule in rules:
    print(f"{rule.id}: {rule.name}")

archived = client.organization.federation.rules.archive("fdrl_01ABCDEFabcdef0123456789XY")
print(archived.id, archived.archived_at)
```

Omit `issuer_id` and the list is not narrowed to one issuer. Both calls need an OAuth token with the `org:admin` scope.